**Q: Claude Code says "Remote Control is disabled by your organization's policy" and mentions `disableRemoteControl`. Our Owner confirmed the toggle is on, and I've logged out and in twice. What else is there?**

Neither of those can help here. When the error mentions `disableRemoteControl`, the block on Remote Control comes from that key in a settings file, and changing your sign-in or the organization's Remote Control toggle leaves it in place. Look through your Claude Code settings files and remove the key. If it turns out to be in managed settings, ask your administrator about it. This is the first cause to check whenever the policy message appears.